The **Projects** item in Claude Code opens the public beta feature in which Claude coordinates related work across parallel threads. For someone on a Pro, Max, or Ultra plan, the item can be absent because Anthropic might not have turned Projects on for that account. Before drawing that conclusion, check the sidebar at claude.ai/code, the desktop app's Code tab, the **More** menu, and the tabs in **Your library**.